**Q: Is there a Claude API call that fetches just one model's details, without anything else?**

Yes. The Claude Models API has an endpoint called Get a Model, which retrieves one specific model. It is a GET request to `/v1/models/{model_id}`, where `{model_id}` is replaced by the identifier or alias of the model you want. Against the Claude API it looks like this:

```bash
curl https://api.anthropic.com/v1/models/$MODEL_ID \
    -H 'anthropic-version: 2026-10-21' \
    -H "Authorization: Bearer $ANTHROPIC_API_KEY"
```

A successful call returns HTTP 200 with a `ModelInfo` object that describes that single model, including its `id`, its `display_name` and a `capabilities` object.